**Fetching search-result links but not links found on fetched pages**

*Managed Agents. Want web_fetch to open URLs from search results, not URLs it finds in pages it already fetched. Possible?*

Yes, through `url_sources.server_tool_results` in the web_fetch entry of the `agent_toolset_20260401` `configs` array. That field decides which results of the web_search and web_fetch tools contribute URLs that may be fetched:

```json
{
  "name": "web_fetch",
  "url_sources": {
    "server_tool_results": {
      "type": "only",
      "tools": [{"type": "tool_reference", "name": "web_search"}]
    }
  }
}
```

The accepted values are `"all"` (the default), `"none"`, an `only` list or an `except` list. Names in those lists must be `"web_search"` or `"web_fetch"`; custom tools are filtered separately with `client_tool_results`. Send the configuration to `POST /v1/agents` on the Claude API with the beta header value `managed-agents-2026-04-01`.